Anthropic's Finance team built custom prompts for Claude that extract key metrics from quarterly results, flag anomalies requiring investigation and draft narrative explanations of variance analysis. Anthropic says its financial analysts also use Claude to generate executive summaries from complex datasets, work that previously required days of manual compilation. Finance further uses Claude to translate technical financial concepts into clear business language for business units.